**My model isn't mentioned either way for my platform. Do I assume kept thinking survives on-demand compaction, or not?**

Assume that it does not. For Claude's on-demand compaction (beta `compact-2026-09-04`), the form that leaves thinking valid in the kept turns should be treated as unavailable for any model not listed on that platform. Claude Fable 5.2, Claude Mythos 5.2 and Claude Mythos 5.1 on Amazon Bedrock are examples.

The list to consult is the Availability section of `https://platform.claude.com/docs/en/build-with-claude/compaction-thinking-blocks`, which names the models and platforms. The Models API won't fill the gap. Its `capabilities.compaction` field, read with the beta header, tells you about on-demand compaction itself and says nothing about whether thinking in kept turns stays valid.